Working with folders and documents in a data room from Claude involves several named tools. Folders are covered by `create_folder`, `create_folders` and `get_folder_documents`. Copying, downloading, summarising and exporting an index correspond to `copy_documents`, `download_file`, `get_document_summary` and `export_document_index`, and deletion corresponds to `delete_documents` and `delete_documents_from_recycle_bin`. These nine tools are listed in the Claude marketplace under Ideals, the plugin for running an Ideals data room from Claude.